A new engineer at a ski resort inherits a guest-help bot and wants to see every lift map and lesson brochure it has stored for Claude. She sets aside an afternoon to write code that fetches one batch of results after another.

Two lines are enough. The Claude Platform Files API keeps uploaded files that messages reference by ID, and Anthropic's Python SDK auto-paginates when the list result is iterated directly:

```python
for f in client.files.list():
    print(f"{f.id}: {f.filename} ({f.size_bytes} bytes)")
```

Each printed line gives a file's ID, its name and its size in bytes, across all pages. Using `.data` on the result would limit the output to the first page. Listing files is free.

This code needs SDK 0.124.0 or later and sends no beta header. The Files API isn't offered on Amazon Bedrock or Google Vertex AI.